GovTribe, according to its listing in the Claude marketplace, "brings U.S. procurement intelligence into your AI workflow." The listing names four uses for that intelligence. Users can find relevant opportunities across federal, state and local agencies, analyze vendor competition, explore teaming partners, and track agency spending patterns. These are the listing's claims about what GovTribe offers people working in Claude.